**What goes in the monthly cost file**

An accountant asks Wei, an operations engineer, for the last 30 days of Claude API spending as a flat file, and wants to know the columns in advance. Wei can follow `export_costs_to_csv`, the Claude Cookbook's Python example for the `cost_report` endpoint of Anthropic's Usage & Cost Admin API. It writes five columns: `date`, `workspace_id`, `description`, `currency` (defaulting to `"USD"`) and `amount_usd`, which is the API's `amount` divided by 100. The range ends at midnight UTC at the start of the current day, so today is not included. It begins `days_back` days earlier, and `days_back` defaults to 30.

```python
from datetime import datetime, time, timedelta

days_back = 30
end_time = datetime.combine(datetime.utcnow(), time.min)
start_time = end_time - timedelta(days=days_back)
params = {
    "starting_at": start_time.strftime("%Y-%m-%dT%H:%M:%SZ"),
    "ending_at": end_time.strftime("%Y-%m-%dT%H:%M:%SZ"),
    "group_by[]": ["workspace_id", "description"],
}
```